**Which Agent Skill risk indicators rank highest?**

*Triaging a queue of Skills for enterprise deployment. What's high risk, what's medium?*

The enterprise risk tier assessment for Agent Skills has seven indicators, and each Skill should be evaluated against them before you approve it.

High concern:
- Code execution (scripts in the Skill directory)
- Instruction manipulation (for example, directives to ignore safety rules)
- MCP server references
- Network access patterns
- Hardcoded credentials

Medium concern:
- Filesystem access scope (paths outside the Skill directory, broad globs, `../`)
- Tool calls (instructions to use bash, file operations or other tools)

The Medium pair still needs attention. Wide filesystem scope might reach unintended data, and for tool calls you should review which operations are performed.